Just one model in the compaction and preserved thinking beta (thinking that stays valid in turns following an API-written summary) is absent from Amazon Bedrock while appearing on every other listed platform. It can be used through the Messages API on Microsoft Foundry (hosted on Azure), Microsoft Foundry (hosted on Anthropic), Claude Platform on AWS, Claude Models on Google Cloud (Google managed), and the Claude API. That model is Claude Sonnet 5.6; on Bedrock, the Sonnet option for the feature is Claude Sonnet 5.5.